**Is the rescue run charged at the original model's price?**

*For cost forecasting I assumed that a `claude-fable-5-2` call rescued by `claude-opus-4-8` is priced entirely as Fable, and that the abandoned part is free. Right?*

Both assumptions are off. With the Claude API's beta refusal fallbacks (the `fallbacks` parameter, which re-runs a declined request on another model in the same call), the two parts are billed separately:

- A decline that happens mid-stream is billed at normal rates, so the abandoned Claude Fable 5.2 part is not free.
- The rescue run is billed at the fallback model's own rates, which are Claude Opus 4.8's in your setup.

For a decline that comes before any output, consult [How refusals are billed](https://platform.claude.com/docs/en/build-with-claude/refusals-and-fallback#how-refusals-are-billed).